What an agent is and how a particular session runs it are configured in separate calls in Claude Managed Agents (beta). The model, prompt, tools and delegation rules describe the agent, so `model`, `system`, `tools` and `multiagent` go to `client.beta.agents.create` in the Python SDK. The environment, `async_tools={"type": "enabled"}` and the spending cap accompany the agent's ID into `client.beta.sessions.create`.

```python
agent = client.beta.agents.create(
    name="Research assistant",
    model="claude-opus-5-6",
    system="Delegate independent sub-questions to copies of yourself. When a request needs dozens of sources read, start a workflow run.",
    tools=[{"type": "agent_toolset_20260401",
            "default_config": {"permission_policy": {"type": "auto"}}}],
    multiagent={"type": "multiagent_20261001",
                "subagents": {"type": "enabled", "predefined_agents": [{"type": "self"}]},
                "workflows": {"type": "enabled"}},
)

session = client.beta.sessions.create(
    agent=agent.id, environment_id=env.id, async_tools={"type": "enabled"},
    budget={"type": "limit", "max_list_cost": {"amount": "500", "currency": "USD"}},  # cents: $5
)
```